One Claude Code plugin can constrain the version of another, and that constraint affects updates. To find out whether an update was skipped for this reason, users could check the `/plugin` Errors tab or `/doctor` from version 2.1.118 (April 23, 2026). With 2.1.119, released the same day, the pinned plugin was moved by auto-update to the highest satisfying git tag.